`Anthropic::BedrockClient` is the Anthropic Ruby SDK's client for Claude on Amazon Bedrock. Constructing it with `api_key:` set to a bearer token and `aws_region:` set to a region makes it authenticate with that token instead of AWS credentials. Requests then go through `client.messages.create`, which takes the `model:`, `max_tokens:` and `messages:` keyword arguments.

```ruby
require "anthropic"

client = Anthropic::BedrockClient.new(
  api_key: "your-bearer-token",
  aws_region: "us-west-2"
)

message = client.messages.create(
  model: "us.anthropic.claude-opus-4-6-v1",
  max_tokens: 1024,
  messages: [{role: "user", content: "Hello!"}]
)
puts message.content.first.text
```